The standby pool in the Kubernetes tier of the Claude Agent SDK hosting cookbook is a set of pre-warmed agent pods kept ready by the gateway, the service that creates and routes to pods. Its size is configurable. A new session can claim one of these pods instantly instead of waiting the 10–30 seconds a pod takes to start (image pull plus container boot). Once a pod has been claimed, the pool replenishes in the background.